**URL policy, request interception, and `confirm` with remote and hosted browsers**

The URL policy, request interception, and `confirm` of the Claude SDK's beta browser toolset (Python and TypeScript) keep running in your process when the browser is remote: in another container, behind a DevTools URL, or supplied by a hosted service. Network controls are another matter for the hosted case. There the provider governs egress and host isolation, your egress policy has no effect, and the driver's request hook is the sole check you hold over the browser's requests. Learn what its network can reach.